A developer is shipping a budgeting plug-in that pulls Claude spending into customers' finance dashboards. Its HTTP client currently identifies itself with whatever generic name the library supplies.

The plug-in is an integration on the Usage and Cost Analytics API, the beta Claude Platform API that reports token usage and cost. Integrations should set their own User-Agent header, the HTTP header that names the calling application, because it helps Anthropic understand usage patterns. The suggested form gives a name, a version and a URL:

```text
User-Agent: YourApp/1.0.0 (https://yourapp.com)
```

The developer substitutes the plug-in's own name, version and web address, then sends the header on calls to `GET /v1/organizations/analytics/usage` and `GET /v1/organizations/analytics/cost`. It goes alongside the required `anthropic-beta: analytics-usage-cost-2026-08-24` and `anthropic-version` headers.